**Will `fallbacks` switch models when I hit a rate limit or overload?**

*I added server-side fallback to my Claude API calls mainly for availability. I expected it to fail over when my main model is overloaded, but I got the error anyway.*

Server-side fallback isn't a failover mechanism for capacity problems. The beta feature (`server-side-fallback-2026-07-01`) has one trigger: a refusal from a safety classifier. Only then does the API retry the request on another model.

Rate limit errors and overload errors come back to your application even when `fallbacks` is set. Keep your ordinary retry handling for them and retry those requests as you would without the feature.